# Decision Guide: Which Zoom Video SDK for Web Event Reports a Media Problem?

The events reference in the Zoom plugin for Claude lists device, network and statistics events for the Zoom Video SDK for Web. The right one depends on the question being asked.

**Was hardware added or removed?** Use `device-change`. The handler gets no payload.

**Is the app allowed to use the microphone or camera?** Use `device-permission-change`. It fires when permissions change, with `name` set to `'microphone'` or `'camera'` and `state` set to `'granted'`, `'denied'` or `'prompt'`.

**Is one simple score per participant enough?** Use `network-quality-change`. It gives a `userId`, a `type` of `'uplink'` or `'downlink'`, and a `level` from 0 to 5. A level of 1 is bad and 5 is excellent, while 0 means unknown rather than worst.

**Are detailed video numbers needed?** Use `video-statistic-data-change`, tagged `type: 'VIDEO_QOS_DATA'`. Its `data` object contains `width`, `height`, `fps`, `bitrate`, `avg_loss`, `max_loss`, `jitter` and `rtt`, plus `encoding`, which is true for send and false for receive.

**Are detailed audio numbers needed?** Use `audio-statistic-data-change`, tagged `type: 'AUDIO_QOS_DATA'`. Its `data` has `encoding`, `bitrate`, `avg_loss`, `max_loss`, `jitter` and `rtt` in common with video, and it adds `sample_rate`.

```typescript
client.on('network-quality-change', (payload: {
  userId: number;
  type: 'uplink' | 'downlink';
  level: number;  // 0-5 (0=unknown, 1=bad, 5=excellent)
}) => {});
```